**Progressive disclosure in practice: what Claude loads from the `claude-api` skill**

Progressive disclosure is the technique of loading documentation only as it becomes relevant. The `claude-api` Agent Skill relies on it because its reference material is broad: two surfaces, each in Python, TypeScript, C#, Go, Java, PHP, Ruby, and cURL. Three inputs narrow what enters Claude's context, namely the project's language, the surface, and the task.

Consider a C# developer adding function calling to a service. Adding tool use in a file is one of the edits that activates the skill automatically, as are changes to prompt caching, adaptive thinking, compaction, batch, files, citations, memory, or a model reference. The language is C#, the task is tool use, and the surface is the Messages API, Anthropic's primary surface for single requests, streaming chat, tool use, batch processing, prompt caching, structured outputs, and custom agent loops. Claude draws on function-calling concepts and C# examples, including the beta tool runner, which the skill covers where a language has one. The same Messages API collection holds SDK installation steps, quick starts, common patterns, error handling, streaming details for chat UIs, common pitfalls, and current model IDs, context window sizes, and pricing, ready for tasks that call for them.

Now consider a PHP developer working on Claude Managed Agents (beta). A different slice applies: PHP instructions for creating persistent agents, starting sessions, streaming events, and handling tool confirmations. Client patterns sit beside them, covering reconnecting to a stream without loss, using `processed_at` to tell queued from processed, handling interrupts and credentials, and avoiding file-mount pitfalls.

Neither developer pays context for the other's language or surface.